After getting a renovation timeline and cost estimate from Claude, a landlord wants to know what he should ask next before committing money. He doesn't want a long checklist.

Anthropic's discernment-nudge skill, found in the anthropics/skills GitHub repository, defines a closing addition, the "nudge," that suits this need. It consists of two or three follow-up questions, never more, which the user could send back to Claude. Each question references something concrete from the answer just given: a number, a named step, or an assumption. For the landlord, that might mean one question about the total cost figure and another about an assumption built into the schedule. The skill offers this moment of reflection so that a bad assumption or missing piece of context can be caught before it matters, and it says the value lies in the specificity of each question.